Potential data exposure, unauthorized access, a vulnerability report or a compliance concern should reach the security team immediately, whichever support tier finds it, without passing through the usual progression of tiers. The person escalating reports what they observed, who or what may be affected, the immediate containment steps already taken and an assessment of urgency. This rule comes from Anthropic's customer-escalation skill, part of the customer-support plugin in the anthropics/knowledge-work-plugins repository, where the path is labeled Any → Security.